**What happens in Claude Code when the API connection drops or stalls?**

*I used to get "Connection closed while thinking" and had to resend. Now I sometimes see "Waiting for API response" instead. What changed?*

Two releases are involved. Claude Code 2.1.181 (June 17, 2026) made API connection drops that happen mid-thinking retry automatically instead of showing "Connection closed while thinking".

The other message is the stream-stall hint, which appears when the response stream goes quiet. Version 2.1.185 (June 20, 2026) reworded it from "No response from API · Retrying in …" to "Waiting for API response · will retry in …". That release also doubled the delay, so the hint triggers after 20 seconds of silence rather than 10.